Ingrid, a platform engineer, wants to see from her terminal whether her Claude Code plugins load cleanly, without opening an interactive session and browsing menus.

The shell command `claude plugin list` reports this. It prints session-only plugins and skills-directory plugins in their own sections, each with `Status: ✔ loaded` or the load error. Session-only plugins load for a single session, and skills-directory plugins are folders in a skills directory, such as `~/.claude/skills/`, that contain a `.claude-plugin/plugin.json`.

To include the plugin she is still developing, Ingrid passes `--plugin-dir` with its path, placed before `plugin list`:

```bash
claude --plugin-dir ./my-first-plugin plugin list
```

Her work-in-progress plugin then appears in the output with its own status or error.